Until a session on a user's machine makes another Claude API call, a newly edited cost code stays invisible to the Claude Compliance API, which Claude Enterprise organizations use to read local sessions. The API reports only the labels that accompanied the most recent retained call. It may also report an empty `{}`, for example when that call was untagged or belonged to a claude.ai project, when the organization lacks eligibility for tags, or when it uses a customer-managed encryption key. The field that behaves this way is `tags`.